**Where `managed-agents-2026-04-01` and `2026-10-21` go**

The value `managed-agents-2026-04-01` is sent in the `anthropic-beta` header, and the value `2026-10-21` is sent in the `anthropic-version` header:

```
anthropic-beta: managed-agents-2026-04-01
anthropic-version: 2026-10-21
```

Both lines appear in each example call that reads a Managed Agents deployment run from `/v1/deployment_runs/{deployment_run_id}`. That call is Get Deployment Run, a beta endpoint of the Claude API that returns the record of one deployment execution.